Every morning Aisha, a freelance web developer, pastes the same export lines into her terminal so Claude Code talks to her client's Google Cloud project. She would like the setting to persist.

Her client uses Claude Models on Google Cloud (Anthropic managed), the Anthropic-run Claude API reached through a Google Cloud project. In Claude Code v2.1.307 or later, the three connection variables can live in the `env` block of her user settings file, `~/.claude/settings.json`. If that file is missing, she creates it:

```json
{
  "env": {
    "CLAUDE_CODE_USE_ANTHROPIC_GOOGLE_CLOUD": "1",
    "ANTHROPIC_GOOGLE_CLOUD_PROJECT": "my-project-id",
    "ANTHROPIC_GOOGLE_CLOUD_WORKSPACE_ID": "wrkspc_01ABCDEFGHIJKLMN"
  }
}
```

She swaps in the real project ID and workspace ID. Setting those same three variables directly in the environment remains the approach when only one shell or a CI job should be configured.